**Giving Claude Code your conventions and domain knowledge**

Suppose you want Claude Code to follow a team's style guide, reuse its coding patterns, or know something about its domain while working on your request. You can put that knowledge in a skill, a `SKILL.md` file of instructions. Material of this sort runs inline, so Claude draws on it alongside what has already been said in the conversation. In Claude Code skills, knowledge of this kind is called reference content.